**My audit script already has every workspace and channel from the Claude Tag API. How do I add the access side, like connectors and repos?**

That access comes in Bundles, which are named sets of access. Call List Bundles, then list each Bundle's targets (its attachments), reading every page. Join the results to your data: a target's `slch_` ID matches one channel, and an `slws_` ID matches a workspace plus that workspace's channels. Then check claude.ai, because the lists leave out some access and channels. Examples are Bundles attached to your Slack defaults, Bundles that Claude Tag manages, and channels that aren't set up. The API is in beta for Claude Enterprise organizations only.